**Q: `stop_reason` came back as `"max_tokens"`. Did I blow through the model's context window?**

No. In the Claude Messages API, `max_tokens` as a stop reason means the output reached the `max_tokens` value that you set in your own request. A filled context window has its own value, `model_context_window_exceeded`. This Python call sets a very small limit:

```python
response = client.messages.create(
    model="claude-opus-5-6",
    max_tokens=10,
    messages=[{"role": "user", "content": "Explain quantum physics"}],
)
if response.stop_reason == "max_tokens":
    print("Response was cut off at token limit")
```

You have two remedies: raise `max_tokens`, or continue the response. If the cut left an incomplete tool use block, retry with a higher limit. Requests with Resumable Messages (beta) enabled use that feature's steps instead.